**Review checklist: units, encoding and open participants in Zoom usage code**

The sample code in the "Minutes Calculation for Billing" guide, part of the partner-built Zoom plugin in anthropics/knowledge-work-plugins, contains several details worth checking when you adapt it.

**Does the meeting UUID contain a slash?** According to the guide, a UUID with `/` or `//` has to be double-encoded before it is placed in a Zoom Reports API URL. The expression is `encodeURIComponent(encodeURIComponent(meetingId))`, applied when `meetingId.includes('/')` is true.

**Is this `duration` in seconds or minutes?** Two Reports API endpoints share the field name but not the unit. Under `/report/meetings/{id}/participants`, a participant's `duration` is seconds and needs dividing by 60. Under `/report/meetings/{id}`, the meeting's `duration` is minutes and becomes the host minutes, the Meeting SDK billing unit.

**What does the per-user report sum?** `getUserMeetingReport(userId, from, to)` calls `https://api.zoom.us/v2/report/users/{userId}/meetings` with `from`, `to` and `page_size: 300`. It adds each meeting's `duration` without conversion, returns the sum as `totalHostMinutes`, and reports how many meetings there were:

```javascript
const totalMinutes = response.data.meetings.reduce(
  (sum, m) => sum + m.duration, 0
);
```

**How does the Windows/C++ tracker treat people still in the session?** The guide's client-side `UsageTracker` for the Video SDK keeps a `std::map` of `ParticipantUsage` records by user ID, each with a name, `joinTime`, `leaveTime` and `hasLeft` flag, timed by `std::chrono::system_clock`. In `calculateTotalMinutes()`, a record with `hasLeft` false ends at the current time. Every interval passes through `duration_cast<std::chrono::minutes>` before it joins the total.